**Q: libyuv I420 to RGB for Zoom Linux frames. What arguments, in what order?**

In the Zoom plugin's Video SDK Linux guide, the libyuv version of `ConvertYUV420ToRGB` makes one call, to `libyuv::I420ToRGB24`. Every buffer is followed by its stride: `width` for the Y buffer, `width / 2` for each of U and V, and `width * 3` for the RGB output. The frame's `width` and `height` come last.

```cpp
#include <libyuv/convert.h>

void ConvertYUV420ToRGB(char* yBuffer, char* uBuffer, char* vBuffer,
                        int width, int height, unsigned char* rgbBuffer) {
    libyuv::I420ToRGB24(
        (const uint8_t*)yBuffer, width,
        (const uint8_t*)uBuffer, width / 2,
        (const uint8_t*)vBuffer, width / 2,
        rgbBuffer, width * 3,
        width, height
    );
}
```

The three input planes arrive as `char*` and are cast to `const uint8_t*` in the call.